Shorter values or a file are the two alternatives suggested when a shell command is turned away because of oversized variable content. The message appears when the variables in a Bash command expand to very long text, a case that leads to the command being denied. This behavior arrived in version 2.1.327 of Claude Code, Anthropic's agentic coding tool.